Batch requests escape the `TypeError` that direct calls such as `messages.create()` raise for sampling arguments in the `anthropic` Python SDK 1.x. A `temperature`, `top_p` or `top_k` entry is still sent to the Claude API at runtime, although static type checking reports it as unknown. This holds for the per-request `params` dict of `messages.batches.create()`. Leaving the entry there is right only when the request needs it, the model accepts it and the API version is `2023-06-01`. Version `2026-10-21` rejects all three parameters on every model, so forwarding does not help there.